An engineer at a game studio wrote a shortcut: if a Claude model does not accept one thinking setting, her code assumes it accepts no thinking settings at all. A teammate reviewing the change doubts that this is safe.

The teammate is right. In the Claude Models API, the `ThinkingTypes` object says which `thinking.type` values a model accepts on requests, and each key should be read on its own. For example, `enabled` can be false while `disabled` is true:

```json
{
  "enabled": { "supported": false },
  "disabled": { "supported": true }
}
```

The fragment shows two of the four keys; the others are `adaptive` and `between_tools`. The fix is to drop the shortcut and check the `supported` value of the exact key that matches the `thinking.type` value a request will send.